**Worked example: moving a support assistant from Claude Opus 4.7 to Claude Opus 4.8**

A team runs an assistant on the Claude API that handles quick product lookups as well as open-ended requests to compare options. They switch it from Claude Opus 4.7 to Claude Opus 4.8, a model with particular strengths in long-horizon agentic work, knowledge work, vision, and memory tasks.

They begin by leaving the prompts alone, since Claude Opus 4.8 performs well on prompts written for Claude Opus 4.7.

In testing, lookup answers come back short while comparison answers run much longer. This is expected: Claude Opus 4.8 matches response length to how complex it judges the task to be, and does not hold to one verbosity. The team's chat window favors brief replies, so they tune the prompt by adding:

```text
Provide concise, focused responses. Skip non-essential context, and keep examples minimal.
```

Some comparisons still over-explain. One engineer drafts a list of things the model should not do. The team instead writes a sample reply at the desired length and includes it in the prompt, because positive examples of concision tend to be more effective than negative ones.

Their last step is an experiment with the effort parameter, which exchanges capability for speed and lower cost. Effort is likely more important on Claude Opus 4.8 than on any previous Opus model, so they run their test questions at each available level (`low`, `medium`, `high`, `xhigh`, and `max`) and compare answer quality with token usage.